The K–2 science lesson in Anthropic's `k12-lesson-plan-creation` skill ends with three phases. In the Sensemaking Discussion, the teacher works from students' observations and does not reveal the explanation. In Model/Representation, students draw a model of what they can see and what they can't see but infer; in OSE-confirmed classes, where the teacher uses OpenSciEd, they update a class consensus model displayed on the wall. The Exit Ticket is one drawing or oral prompt: "Draw what you think is happening and tell me why."